"Evolution of abstraction" is one of the predictions in Anthropic's 2026 Agentic Coding Trends Report. It forecasts that most of the tactical work on code, meaning writing, debugging and maintaining it, shifts to AI. Engineers, in this forecast, focus on higher-level work instead. The report gives architecture, system design and strategic decisions about what to build as examples of that higher-level work.